**Q: Which startup flags stop `/tui` from changing the renderer in Claude Code? My error mentions "launch flags".**

The full reason reads `launch flags: a custom system prompt, a tool allowlist, or restricted settings`. It appears when the session began with a flag that Claude Code doesn't pass back to the process it restarts during a renderer switch. Those flags include:

- `--system-prompt`
- `--system-prompt-file`
- `--append-system-prompt-file`
- a `--tools` allowlist
- `--setting-sources`
- `--permission-prompt-tool`

With any of these in play, `/tui` shows `Cannot switch renderers in this session` and changes nothing. Run `/tui fullscreen` or `/tui default` in a session launched without such flags, and Claude Code saves the `tui` setting there.